Choosing a GitHub token for a Claude Managed Agents session (beta) starts from what the agent will do. Keep permissions minimal with a fine-grained personal access token instead of one that reaches widely across your account. An agent that reads or files issues needs `public_repo`, or `repo` when the repository is private. One that clones a private repository or opens pull requests needs the `repo` scope.